A conference organizer is assembling a panel on enterprise AI and wants to know who at Salesforce answers for keeping its platform running, secure and well governed. That person is Meir Amiel, Salesforce's President and Chief Trust and Infrastructure Officer. His remit covers the trust and infrastructure foundations that Salesforce customers rely on every day, which break down into four areas: availability, security, governance, and compliance.

To get a sense of his views before drafting questions, the organizer can read the interview Anthropic published with him on claude.com. It is titled "Salesforce's Meir Amiel on why safeguards belong in architecture," sits in the Perspectives category, and is dated December 18, 2026. In it, Amiel discusses what Salesforce needed from safeguards for frontier models, how automated review in Claude's Enterprise Frontier Safeguards will handle customer data, and the questions he would ask any AI provider.